**Q: Why does my Claude agent feel so sluggish since I moved everything over to the computer use tool? Is that expected?**

Yes. Among Anthropic-provided tools on the Claude API, computer use (`computer_toolset_20260801`) is the most general option and also the slowest, because Claude typically needs a fresh screenshot after each batch of actions. Its generality comes from operating a full desktop: Claude receives screenshots and issues mouse and keyboard actions, so it can drive any application a human can, which subsumes most other tools.

Prefer narrower tools wherever they cover the job. The text editor and bash tools handle editing files and running tests, web search and web fetch handle finding and reading pages, and browser use handles tasks that stay inside webpages. Keep computer use for what nothing else fits.